**Saving a run's script from `/workflows`**

The `/workflows` command in Claude Code lets you save a dynamic workflow, a subagent-orchestrating script Claude wrote, as a reusable command. Run it, select the run worth keeping, and press `s`. In the save dialog, Tab toggles between the project location (`.claude/workflows/`) and the personal location (`~/.claude/workflows/`), and Enter saves.

```text
/workflows
```

In future sessions the workflow runs as `/<name>` from either location, repeating the same orchestration each time.